**How long should credentials issued to a self-hosted session last?**

Credentials that a service issues to a Claude Code session should never outlive the session token they were derived from, and a shorter lifetime is also fine. In self-hosted environments, available in public beta to Team and Enterprise plans, that token is the JWT in `CLAUDE_CODE_SESSION_ACCESS_TOKEN`. After verifying it, read the Unix timestamp at which it expires and cap the new credentials there or earlier. The claim holding that timestamp is `exp`.